The Claude Security plugin for Claude Code, which is in beta, runs its vulnerability scans inside the user's session, on the user's own machine. A scan can target any repository that the user is able to clone. For model access, the scans draw on the Claude access that the user already has.